**Q: Am I right that, in the sample conflict-of-interest language of the anthropics/healthcare protocol template, the study leaders set disclosure rules together with the NIH institute?**

Yes. In the customizable example text under 10.1.12 Conflict of Interest Policy of that clinical trial protocol template, study leadership, in conjunction with the NIH Institute or Center (IC), has established policies and procedures for all study group members to disclose all conflicts of interest. The institute's name goes into the placeholder `<specify NIH Institute or Center (IC)>`. The tenses differ within the sentence: the disclosure policies are described as already established, while the leadership and the IC "will establish a mechanism for the management of all reported dualities of interest." This is sample wording, offered as a guide.